Picture a fitness app that gives each member a coaching agent with its own memory on Claude Managed Agents. The backend developer plans to launch a memory cleanup job for every member at midnight on Sunday and wonders how many of those jobs she can start in a burst.

Those jobs are dreams: asynchronous runs in which Claude reads a memory store and past session transcripts, then writes a new store with duplicates merged and stale entries replaced. The feature is in research preview, and during that period default rate limits apply to dream creation, which is the `client.beta.dreams.create` call in the Python SDK.

If the Sunday burst needs more than the defaults allow, the route to higher limits is to contact Anthropic support at https://support.claude.com.